Jun handles IT for a small landscaping firm. The owner wants to add a website-building extension to Claude, and Jun would like to see the list of actions it exposes before agreeing.

The extension is Copy Any Design, a plugin by WeInc that turns a website a user likes into the user's own site in that design. Its listing in the Claude marketplace names ten tools:

```
check_domain
connect_domain
copy_design
design_from_screenshot
import_design
my_websites
publish_website
read_design
refine_design
website_details
```

The listing also describes what the plugin does overall. It rebuilds a design from a public link, a screenshot, a mock-up or a Claude Design shared link, and Claude can publish the result to a free weinc.app address and connect the firm's own domain. For Jun's review, one statement from WeInc matters alongside `publish_website`: nothing goes public without the user's yes.